**Q: People on my team say one thing in Slack and another in meetings. If Claude builds a status tracker from both, which version ends up in it?**

Claude reconciles the updates it finds across your connected tools into a single view, and it may adjust a figure when the sources disagree. In an example tracker for Project Hermes built in Claude.ai, Sarah had written "80% done" in Slack, but her 1-on-1 notes mentioned complexity in the task. Claude entered 45% in the tracker instead of copying the Slack number. It did not make the change quietly: the summary it returned with the tracker listed both statements and said the value had been adjusted to 45%, so the user could see the reasoning.